# Sequence of a session: from calendar search to attendee list in the board-minutes skill

Anthropic's corporate-legal plugin, published in the claude-for-legal GitHub repository, includes a board-minutes skill for drafting board and committee minutes. Its first two steps run in this order.

**First, the search (Step 1).** If the calendar connector is authorized, Claude is told to search for upcoming events that match board and committee keywords. The terms are "Board of Directors", "Board Meeting", "Audit Committee", "Compensation Committee", "Comp Committee", "Nominating", "Nom/Gov", "Governance Committee", "Special Committee" and "Board of Directors — [Company]". The window is 30 days forward. When that turns up no upcoming meeting, the search goes 14 days back, since minutes are often drafted after the fact.

**Next, the choice.** Claude lists the meetings it found, each with name, date, time and location, and asks: "Which one are these minutes for? Or is it a different meeting not on here?" Without an authorized connector, or with an empty result, it asks directly what the meeting is, what date it falls on, and whether it is the full board or a particular committee.

**Then, the metadata.** Once the meeting is identified, four things are confirmed or filled in: the meeting type (full Board of Directors or a named committee), the date and time, the location or platform (in-person address, Zoom, Teams or telephonic), and whether proper notice was given or waived. The skill remarks that a waiver of notice is a common exhibit.

**After that, attendance (Step 2).** Claude asks for the attendee list, or offers to pull it from the calendar invite if the connector is authorized. The board composition in the practice-level CLAUDE.md is the starting point. The questions cover which directors were actually present, which were absent, whether absent directors had advance notice, who chaired and who acted as secretary.